Turning thinking off on the Claude API means sending `thinking: {type: "disabled"}`, and acceptance of that setting depends on the model. Code that switches between models can check first by calling `GET /v1/models/{model_id}` for one model or `GET /v1/models` for the list. Since October 5, 2026, these Models API responses give the answer in `capabilities.thinking.types.disabled`.